**Q: My endpoint returns 403 to reject a tool call from a Claude Code HTTP hook, yet the call goes through. Isn't an error status a block?**

Generally not. To block a tool call, the endpoint of an HTTP hook (`type: "http"`) must return a 2xx status with the appropriate `hookSpecificOutput` fields in the JSON body.

Any other status, or a request that fails, makes Claude Code report a non-blocking error and let the action continue. The exception is a hook whose failure blocks the action. If you want a failed endpoint to stop the action, set `onFailure: "block"` on the hook.